`model: null` is an invalid override in Claude Managed Agents (beta). Placed in an `agent_with_overrides` object, which customizes an agent for a single session, it makes the create request fail with HTTP 400 and the error `agent_model_required`. The reason is that a session always needs a model. Two valid choices remain: give `model` a replacement object such as `{"id": "claude-sonnet-5-6"}`, or omit the field so the session inherits the model of the referenced agent version.